**I denied WebFetch in our Claude Code permission rules. That cuts Claude off from the internet, right?**

No. A WebFetch deny rule blocks only Claude's fetch tool. If Bash is still allowed, shell commands such as `curl` and `wget` can reach any URL.

Permission rules and sandboxing work at different layers. Permission rules allow, ask about, or deny specific tools and commands, through keys such as `permissions.allow` and `permissions.deny`. Sandboxing provides OS-level filesystem and network isolation with domain allowlists, through `sandbox.enabled` and `sandbox.network.allowedDomains`. Bash sandboxing can therefore limit which hosts `curl` and `wget` contact. Even so, it isn't a security boundary and shouldn't be treated as one.